Oskar, a freelance developer, tuned a document-lookup assistant for a furniture retailer, and some of his scores barely moved. Before telling the client, he wants a published comparison to see whether small gains on those numbers have a precedent.

The Claude Cookbook guide on Retrieval Augmented Generation (RAG), which Anthropic published on July 2, 2024, supplies one. RAG lets Claude use a company's knowledge base, and the guide's recorded run compared an improved pipeline with a basic one. Average precision went from 0.43 to 0.44, average recall from 0.66 to 0.69, and average F1 score from 0.52 to 0.54. In the same run, end-to-end accuracy moved from 71% to 81%. Claude 3 Haiku generated the answers and Claude 3.5 Sonnet acted as judge, so Oskar should expect different absolute values if he re-runs the evaluation on current models.